`Your organization's launcher started a different Claude Code version` is a card in Claude Desktop on 3P. It appears when a corporate launcher, the program an organization uses to start Claude Code, runs a version that does start but that Claude Desktop doesn't accept. Claude Desktop stops that process before showing the card, and the Code session doesn't start. Corporate launchers handle sessions on macOS and Linux devices and on macOS and Linux SSH hosts, so those are the sessions where this card can show up.